Priya runs platform engineering at a logistics firm. Her team already keeps its cloud setup in version-controlled Terraform files, and she wants the company's access groups in Anthropic to be written down and reviewed the same way.

The Anthropic Terraform provider covers this. It manages an Anthropic organization and Claude Managed Agents resources as code, and it includes a resource called `anthropic_rbac_group`, which represents one RBAC Group (a role-based access control group). Running `terraform init` installs the provider from the Terraform Registry for any configuration that uses `source = "anthropics/anthropic"`, the only official address.

```terraform
resource "anthropic_rbac_group" "example_rbac_group" {
  name = "Engineering"
}
```

Priya should plan for change. The provider is public beta, pre-release software, and Anthropic warns that breaking changes may require updates to her configuration.